A ski resort's on-call runbook for its lift-status chatbot includes an emergency stop: "disable our encryption key and the bot goes silent immediately." The chatbot calls the Claude API from a workspace on Claude Platform, and the key has been in effect there for months.

That step doesn't work as an instant switch. On Claude Platform, when a customer-managed key (an encryption key that your organization controls and attaches to a workspace) is revoked or disabled after it has taken effect, requests can keep succeeding for up to an hour. Once that window ends, requests to the workspace fail, and they go on failing until the key problem is recovered from.

The runbook therefore needs two corrections. Chatbot replies may continue for as long as 60 minutes after the key is disabled, and the failure that follows hits every request to the workspace, including any other app that sends traffic through it.